Posting, publishing, closing, deleting and changing access on the no-cows board and in Forgejo are things that some tools of one Claude plugin can do, and its marketplace listing on claude.com says so directly. Moving money is ruled out: the listing states that none of the tools does it. Anyone who wants to check each tool is directed to the README section titled "What this server's tools can do". The plugin in question is No Cows.